**Q: I mostly glance at Asset Balances in TRES Finance for a portfolio total. What else is in there, and what do people use it for?**

The key columns of the TRES Finance Asset Balances report (`RAW_BALANCES`) include Amount (T), Fiat Value ($), Unit Price ($), Cost Basis ($), Unrealized Gain ($), Balance State, Reconciliation Status and Is Verified. Besides portfolio overview, the TRES Finance report catalog lists wallet audits, cost basis review and unverified token cleanup as uses. A staking position check is done by filtering on Balance State. Historical balance lookup is also possible with Time Capsule, an option that, when enabled, generates a report reconstructing balances at a past date.